**Restricting a field to a few choices, and accepting lists**

I'm building a flight search tool with the Anthropic Ruby SDK. The cabin should be one of four fixed values, and I also need a field that holds several numbers. How do I express those in my `Anthropic::BaseModel` schema?

**Answer:** For the fixed choices, use `Anthropic::EnumOf[...]`, which limits a field to the set of values in the brackets. For the list, use `Anthropic::ArrayOf[Type]`, which declares an array whose element type can be any supported type.

```ruby
required :cabin, Anthropic::EnumOf[:economy, :premium, :business, :first]
required :coordinates, Anthropic::ArrayOf[Float]
optional :preferred_airlines, Anthropic::ArrayOf[String], nil?: true
```

The `cabin` field allows only those four values, and `coordinates` is an array of decimal numbers. The last line shows an array of strings that may be omitted or be nil.